The `/debug` skill in the Engineering plugin of Anthropic's knowledge-work-plugins repository offers users tips on reporting a problem. One is to share error messages exactly: "Don't paraphrase. The exact text matters." Another is to mention what changed, because the skill regards recent deploys, dependency updates, and config changes as the top suspects.